**Q: I'm new to the Common Room plugin. When I ask Claude to look someone up, what goes at the top of the profile? I assume scores come back as numbers and not "hot" or "warm"?**

That's right about scores. The contact-research skill in the Common Room plugin (in Anthropic's `knowledge-work-plugins` repository) has Claude show all scores as raw values or percentiles in the Scores section, which appears only when scores were returned. Above that sit two sections. Overview is two sentences covering who the person is, their role and their relationship status. Details lists title, company, email, the LinkedIn URL and other profiles, meaning Twitter/X, GitHub and a CRM link if one is available.